A developer at Nadia's company needs a build to reach one more download site. The administrators require Claude Code's sandbox and keep a strict list of allowed sites, so he adds the site in the repository's own settings. It has no effect, and he asks Nadia, the administrator, whether something is broken.

Nothing is broken. Claude Code 2.1.285 changed sandbox settings on September 29, 2026 so that project settings cannot:

- widen or turn off an admin-required sandbox
- replace the proxy behind a managed deny list
- extend a strict allowlist
- reopen managed read-denies, the blocks on reading that an administrator set

The developer's edit tried to extend a strict allowlist from project settings, which is the third case. If Nadia agrees that the site is needed, the change cannot come from the repository's settings, so it falls to her as the administrator.